A volunteer maintainer of an open-source library had two chores waiting: work out how two modules interacted in a reported bug, then tidy a tangled function and write its missing docs. Cody, Sourcegraph's AI coding assistant, had a feature for each, and Anthropic's case study described the Claude 3 model family as integral to both. The chat feature lets developers ask questions and receive answers related to their entire codebase, which helps them quickly resolve issues and understand complex code interactions. That suited the bug. The custom commands feature lets developers request that Cody perform specific tasks, such as refactoring code or generating documentation. That suited the cleanup and the docs. The Claude 3 family behind these features consisted of Haiku, Sonnet and Opus.